"AI Companion Integration" is a use-case guide inside the Zoom plugin, a Claude plugin kept in the `partner-built` folder of Anthropic's `knowledge-work-plugins` repository on GitHub. The file sits at `partner-built/zoom-plugin/skills/general/use-cases/ai-companion-integration.md`. It explains how to integrate with Zoom AI Companion, Zoom's set of AI features, to work with meeting summaries, transcripts and other AI-powered features.